Text is faster to build and faster for the user, so most MCP tools are fine without UI. The exceptions each map to a widget type: destructive or billable actions get a confirm dialog, jobs the user wants to watch over a long run get progress or live status, and charts, maps, diffs or previews get a display widget. Files, contacts or records that Claude can't rank call for a picker or table, and structured input it can't reliably infer calls for a form. This guidance belongs to Anthropic's `build-mcp-app` skill.